**`--add-dir` when resuming a Claude Code session**

`--add-dir` is the Claude Code CLI flag for adding directories to a session. Claude Code doesn't restore it when you resume with `claude --continue` or `claude --resume`, so the flag has to appear on the resume command again:

```
claude --continue --add-dir ../shared
```

The same flag covers directories that you added during the session with the `/add-dir` command. Skip it when you reopen a background session while it runs, or when you resume a stopped one by full session ID with `--bg`, because launch flags aren't repeated in those cases.